`--limit` in the Anthropic CLI (`ant`) controls one thing on a list endpoint: the page size requested from the server. It puts no ceiling on how many results come back overall, because `ant` auto-paginates list endpoints and keeps fetching further pages. The flag that bounds the total number of results is a different one, `--max-items N`.